Adding `url_sources` to a web fetch tool definition on the Claude API narrows the origins from which URLs may be fetched. It is optional and has one key per source: `user_input` for user messages, `client_tool_results` for client-side tool results, and `server_tool_results` for previous web search or web fetch results. Each key defaults to `{"type": "all"}`. Supported tool versions are `web_fetch_20250910`, `web_fetch_20260209`, `web_fetch_20260309`, and `web_fetch_20260318`.

```json
{
  "type": "web_fetch_20260318",
  "name": "web_fetch",
  "url_sources": {
    "server_tool_results": { "type": "none" }
  }
}
```